**Q: We've decided on multi-agent anyway. How should we divide the work between agents?**

Divide it by context rather than by problem type, says Anthropic's October 22, 2026 article "Building agents: When to fold subagents into your main agent loop." Start with the simplest pattern that could work, such as generator-verifier or orchestrator-subagent. Then give each subagent a piece of work that needs little from the rest of the system, and have it hand back a compact result. Good candidates are independent research paths, separate components with clean interfaces, and black-box verification. Anthropic warns that agents split by problem type end up in a "telephone game," passing information back and forth while each handoff degrades fidelity.